Take a Claude Managed Agents session (beta) whose previous turn has completed, and a TypeScript client about to give it a follow-up request. A tool loop started now would read the history, find the most recent turn finished and quit, leaving nothing running to answer the tool calls that the follow-up produces. This is the startup behavior of the reference custom tool loop, the client pattern that rebuilds call state from session events. Sending the `user.message` first and launching the loop second avoids the early exit.